**What should I type into Claude Cowork to get a debrief summary with a hire recommendation at the end?**

Leave the recommendation out. Claude does not make hiring decisions, so the debrief brief only organizes the evidence for the people in the room. With the scorecards, rubric and interview plan in your working folder, use the suggested prompt:

```
Synthesize the interviewer scorecards into the debrief brief: where the panel converged, where they split, which signals are strong versus anecdotal, which competencies weren't covered, and the three questions to resolve in the debrief. Do not recommend hire or no-hire; that decision belongs to the panel.
```

The final sentence tells Cowork explicitly what not to do. The three questions give your panel the open points to settle before it decides.